# How a telemetry destination covers workspaces in the Claude API

A telemetry destination in the Claude API is an OpenTelemetry destination registered for an organization, and the API exports spans to it. Each destination covers some set of the organization's workspaces. The type `TelemetryDestinationWorkspaces` describes that coverage, and it takes one of three forms:

- `TelemetryDestinationWorkspacesAll`
- `TelemetryDestinationWorkspacesInclude`
- `TelemetryDestinationWorkspacesExclude`

Requests use a parallel type. When a create or update request sets coverage, it does so through `TelemetryDestinationWorkspacesParams`, whose variants are `TelemetryDestinationWorkspacesAllParams`, `TelemetryDestinationWorkspacesIncludeParams` and `TelemetryDestinationWorkspacesExcludeParams`. The names match the first three, with `Params` added at the end.

Coverage is not exclusive. Several destinations can cover one workspace, and every one of them receives that workspace's spans while it is enabled. A destination's state, enabled or disabled, determines whether it receives deliveries. A caller can set either state, and the API also disables an enabled destination on its own in some cases.

An `include` or `exclude` destination has a workspace list, but that list is not part of the destination object. Retrieving a destination with `GET /v1/organizations/telemetry_destinations/{destination_id}` gives its configuration, state and most recent delivery results. Reading the entries on the workspace list takes a separate request that lists the destination's workspaces. Deleting a destination deletes its workspace list along with it.